Morning runs of a weather-briefing generator's test suite pass comfortably, while afternoon runs of identical code score lower. The developer starts to suspect that Claude answers worse later in the day.

Her harness, the code that runs the eval, sends each Claude API request once and marks any error as a failed case. Transient 429 and 529 errors that go unretried show up as spurious failures. They can make one time of day look worse than it is, and they can do the same to one variant, so a good prompt may lose a comparison because it met more errors.

The harness should retry these errors with jittered backoff, cap the attempts, and record the attempt count per row. An API error that persists after the retries goes to the `errors.jsonl` sidecar file and not into `results.jsonl` as a wrong answer.